**Code review: a per-minute cost query grouped by a Project tag**

The request below targets the Claude API's beta Get Cost By Dimension endpoint, called with a `read:analytics` key or an Admin API key (organizations with HIPAA readiness enabled cannot use it). The query is wrapped for reading.

```http
GET /v1/organizations/analytics/cost
  ?starting_at=2026-09-14T06:00:00Z
  &ending_at=2026-09-14T18:00:00Z
  &time_bucket_width=1m
  &group_by[]=tags.claude_project[cost_code]
  &tags[claude_project][cost_code][]=CC4410
  &tags[claude_project][cost_code][]=
  &rbac_group_ids[]=rbac_group_...
anthropic-beta: analytics-usage-cost-2026-08-24
```

**Range too long.** Minute buckets allow 24 hours in general, but grouping by a tag or by `claude_project_id` cuts that to 6 hours. This asks for 12. Split it into two requests.

**Conflicting parameters.** Grouping by a tag cannot be combined with `rbac_group_ids[]`. Run the group question separately. That filter takes `rbac_group_...` IDs or bare group UUIDs, matches when the user was in any listed group on the UTC day of the usage, and never matches usage lacking group attribution.

**Tag logic is valid; confirm the intent.** Both values sit under the key `cost_code`, so they are joined with OR: usage tagged `CC4410`, or usage with no value for the key, which is what the empty entry selects. A second key would be joined with AND. The ceiling is 20 values per request, counted over all keys.

**Tag kind.** `tags[claude_project]` tests the tags of the claude.ai Project where the usage ran. `tags[claude_apps][cost_code][]=CC4410` instead tests the value that `tags.claude_apps[cost_code]` displays as a `group_by[]` entry.

**Operational notes.** Tag keys and values travel in the URL and can show up in request logs. A parent organization's API key, or an organization that can't use these tags, gets a 400 for this filter.